A host running the merchant agent from Anthropic's `commerce-agents` repository on a model before 5.5 sometimes has to save the entire conversation again. The loop for those models compacts a long `messages` list, and the signal to re-store it is a nonzero `results_cleared` on `turn_complete`. Other traits set this loop apart in `merchant_agent_runtime`: context placed in a second system block, forced grounding reads, the staging reminder, and turns that finish on their chips. That last trait corresponds to `round_closes_turn`, found in `commerce_common/turn.py`.